**Which TypeScript type describes the auto mode fallback message**

When a Claude Agent SDK session running in the `auto` permission mode gets switched to a model that mode can't use, it moves to `default` mode (on Claude Code v2.1.299 and newer) and emits a notice: a `system` message of subtype `status` whose `permissionMode` is `"default"`. TypeScript code that handles this notice works with the type the TypeScript SDK assigns to it, which is `SDKStatusMessage`.